`tool_reference` blocks that you remove from an async call's progress update or late result in the Claude Messages API don't reach Claude. When Claude needs them, turn that one call into an ordinary call and put only those blocks in its single final result. The change is limited to that call: other calls can stay async, and the wait tool remains in `tools`.